`external_user_details.reference_id` is where a Claude API user profile keeps your own stable identifier for the end customer it represents. Uniqueness isn't required of it. Its neighbor `external_user_details.country` describes the end customer as well, so it takes the customer's country rather than yours. The Anthropic Python SDK sends both like this:

```python
client = anthropic.Anthropic()

profile = client.user_profiles.create(
    external_user_details={"reference_id": "cust-8f2a1c", "country": "US"},
)
```